A firm associate or paralegal may be working from an eDiscovery export, a custodial file set or a Bates-numbered production and need a timeline of what those documents show. For that setting, the case theory is taken from the configuration, events are extracted from the document set, and the result carries Bates citations. This behavior is the `--documents` mode, which the chronology skill makes the default for those two roles. The skill is part of the litigation-legal plugin in Anthropic's anthropics/claude-for-legal GitHub repository.